**How to source eval cases for a commerce agent**

These steps follow the advice in Anthropic's guide to the anatomy of effective commerce agents, published September 2, 2026. An eval case, in the guide's approach, is a constructed test state plus a test user message, from which the agent runs and its outcome is graded.

1. **Bring in the people who see failures firsthand.** Design cases with subject-matter experts from teams such as Product, Legal, Merchant Ops, Customer Care, and Category Management. The guide holds that real failures make the best evals.
2. **Set a first target.** It calls 50-100 eval cases per user flow a good starting point.
3. **Mine production transcripts.** They are a great stream of new cases, the tricky ones especially.
4. **Pair each positive case with a negative one.** Both desired and undesired behaviors need testing. Write a "should serve" for every "should refuse," and a "should just do it" for every "should ask." The authors, Ali Shazal and Matthew Koen, call missing negatives the most common gap they find in a suite.
5. **Vary the starting state.** The authors said they had observed most suites to be heavy on clean-state cases. Make sure a share of yours begins from long, messy, or contradictory conversation histories.
6. **Expand with coding agents.** They are good at generating additional cases and adversarial variants. Anthropic's reference repository, anthropics/commerce-agents, includes a Claude Code plugin with an eval-authoring skill built with the approach that Anthropic recommends.

The same repository holds both a consumer agent and a merchant agent, with runnable examples for retail, travel, telecom, and entertainment.